**Do I have to set `risk_detection.serve` to get the feature?**

*My self-hosted Claude Managed Agents settings file has no such key, so I assume it's off until I add `serve: true`.*

That assumption is wrong. The key decides whether the server offers risk detection, and when it's absent the default is on, provided the server can run it. Setting `false` turns it off.

Writing `serve: true` yourself makes startup stricter. The server then doesn't start in any of these cases:

- `retention_age` is under `672h`.
- The file has a `mail` section in which only one of `mail.username` and the password is set.
- The server is set up for several tenants.

Offering the feature is separate from running it: the first check starts when an administrator turns risk detection on.